No answer to the user's last message, and no thinking, is returned when the Claude API summarizes a conversation through on-demand compaction (beta, header `compact-2026-09-04`). One block arrives by itself, and it carries the summary. Its type is `compaction`. Code can recognize this outcome from the stop reason, which is `"compaction"`. In the Python SDK it is read as follows:

```python
print(f"Stop reason: {response.stop_reason}")
```